`{correct, formatted, concise}` is an example of atomic metrics in a Claude Platform eval: three independent properties, each scored as its own metric. The alternative is a holistic score that blends everything into one number. The atomic form is preferred because it is more reproducible, easier to calibrate and diagnostic. When an LLM judge (a grading model) does the scoring, a separate judge call per property is the better arrangement.